To see when an agent calls the model during a Claude Managed Agents session on Amazon Bedrock (beta), read `GET /anthropic/v1/sessions/{session_id}/events/stream` and look for a pair of span events. Completion of a model request is announced by `span.model_request_end`. Initiation by the agent is announced by `span.model_request_start`, which carries a `type`, a string `id` and a `processed_at` value in date-time format giving the start time.